# Four gates to pass before approving a self-hosted sandbox

Claude Managed Agents (beta) can run an agent's tools in a cloud environment, which Anthropic manages, or in a self-hosted sandbox, where a worker program on your infrastructure executes them. Take a self-hosting proposal through these gates in order.

**Gate 1: Which platform carries the traffic?** If the answer is Amazon Bedrock, stop here and follow AWS's documentation for setup. AWS operates the service on Bedrock, and the agent's built-in tools run in your own AWS account or on your own machine. Claude Platform on AWS is a different case, because Anthropic operates the service there.

**Gate 2: Does the agent need memory stores?** On Claude Platform on AWS and on Claude Models on Google Cloud (Anthropic managed), memory stores are usable only by sessions in a cloud environment. An agent on either platform that depends on them fails this gate and stays in the cloud environment.

**Gate 3: Does the plan include an MCP tunnel?** A tunnel is a way to reach a private MCP server. Tunnels are in research preview, need an access request and are offered only on the Claude API. The sandbox choice has no effect on that limit, so self-hosting on a cloud platform doesn't unlock them.

**Gate 4: Has the team accepted both costs?** The first cost is operational: the team becomes the operator of the worker hosts. The second is a set of cloud environment features that stop working: `file` and `github_repository` session resources, repository skill discovery, environment variable credentials in vaults, and the preinstalled runtimes and packages.